**Q: I keep hearing about MCP "hosts." I thought it was just a client talking to a server. What's the actual layout?**

There are three roles, not two. As of specification version `2026-07-28`, the Model Context Protocol (MCP) uses a client-host-server architecture. The host is the application process, and a single host can run many client instances at once. Those clients are what talk to the servers.

The protocol itself is built on JSON-RPC, and its focus is exchanging context between clients and servers. Splitting things into host, clients and servers lets users bring AI capabilities into different applications while security boundaries stay clear and each concern stays isolated from the others.